`enforceConsoleSignInOrgList` is a boolean key in Claude Desktop on 3P, available since version 5.11492.0. When on, it lets only organizations in the Required organization list sign in with Claude Console. It applies where the profile sets `forceLoginOrgUUID` and uses Claude Console sign-in with the Anthropic (Claude API) provider. The key can be set in an MDM profile only: the local configuration file cannot hold it, a bootstrap server's value is ignored, and the Admin Console does not offer it.